**Advanced file analysis in Chat** is a Claude for Government setting to check when Claude, in Claude Desktop's Chat, can't open an attached Word, Excel, or PowerPoint file or can't work with a very large PDF. If the setting isn't in effect for the user, that is one likely cause. Two other likely causes exist: the app is out of date, or Claude Desktop can't start Claude's workspace on the device.